**Q: My subagents keep launching helpers, which launch their own helpers. How do I make that chain shallower in Claude Code?**

Set the environment variable `CLAUDE_CODE_MAX_SUBAGENT_SPAWN_DEPTH` to the number of subagent layers you want beneath the main conversation. The default allows three. This `settings.json` entry caps nesting at two:

```json
{
  "env": {
    "CLAUDE_CODE_MAX_SUBAGENT_SPAWN_DEPTH": "2"
  }
}
```

With `"2"`, your subagents can still delegate to a second layer, but that second layer can't use the `Agent` tool to delegate any further. A value of `1` stops your subagents from delegating with the `Agent` tool at all, which leaves a single layer under the main conversation.